A university lab's systems administrator told Claude Desktop on 3P (third-party) to start everyone at the highest effort. After she moved a different model to the top of the list, researchers reported that it opened at a lower level, and she suspects a broken profile.

One likely cause is the fallback rule of `defaultModelEffort` (since version 2.110.0), the key that sets the starting effort level of the default model, meaning the first listed model.

```json
{"defaultModelEffort": "max"}
```

The accepted levels are `low`, `medium`, `high`, `xhigh`, and `max`. When the key names a level that the default model does not offer, the level becomes the nearest lower one. If the model's highest level were `high`, a setting of `max` would start it at `high`. When no lower level exists, the model's lowest level is used, so `low` on a model whose levels began at `medium` would become `medium`.